Looking for a server-tool option on `LanguageModelSession` turns up nothing, as the session type belongs to Apple. With Claude for Foundation Models (beta, Swift, iOS, macOS, visionOS and watchOS 27), the tools that run on Anthropic's side are attached to the model object that the session receives. A conversation that needs other server tools gets another model object, built with its own `serverTools:` value on `ClaudeLanguageModel`.

```swift
let model = ClaudeLanguageModel(name: .sonnet5, auth: auth, serverTools: [.codeExecution])
let session = LanguageModelSession(model: model, tools: [FindRestaurantsTool()])
```